**What scope goes on the token for a service that checks our customers' zero data retention eligibility?**

Use `workspace:developer`. A workload running the check on which of your customers ("end customers") are eligible for zero data retention (ZDR) authenticates with a Workload Identity Federation token carrying that scope. When you run the check yourself on your own machine, CLI sign-in is the method to use. Scope isn't the only condition: in both setups, the credential needs the developer role or higher. Valid credentials also aren't enough to obtain Anthropic's eligibility list, which your company gets only after accepting the Platform Zero Data Retention terms.